**Once I attach a read/write folder in Claude Desktop on 3P, what inside it can the agent reach? Are my keys and passwords automatically off limits?**

Not all of them. Within an attached read/write workspace folder in Claude Desktop on third-party (3P), the agent can read and write the files that your OS account can reach. In the Claude tab, Claude Desktop blocks a set of protected locations, such as `~/.ssh`. That set doesn't include every file that holds credentials, so a credentials file stored in the folder you attached may still be readable and writable by the agent. Check what a folder contains before you attach it to a session.